Consider a coding assistant built on the Claude API that sends a 6K token system prompt with every request, along with detailed definitions for several tools. It may also resend the same message content many times. Large system prompts, complex tool schemas and repeated messages are exactly where prompt caching pays off most, since later requests read the unchanged material from the cache instead of having Claude process it again.